Zoom Team Chat webhooks, as the Webhook Architecture guide in the Zoom plugin for Claude defines them, are HTTP POST requests. Zoom sends them to a chatbot's Bot Endpoint URL, the address where the developer's server listens, when specific events happen, for example slash commands, button clicks and form submissions. The guide summarizes the flow like this:

```
User action in Zoom → Zoom sends webhook → Your server processes → Send response
```